**Appended, then expanded**

Discovery of a deferred `get_weather` tool triggers two steps inside the Claude API. A pointer to the tool is added inline in the conversation, and that pointer is then turned into the complete definition that Claude reads. The definition does not go into the system-prompt prefix, which excludes tools with `defer_loading: true`. The pointer in this process is the `tool_reference` block, part of tool search on Claude 4.5 and later models.